Amara writes integration tests for an internal admin tool at a university. One test tries to remove an Artifact using a made-up ID and expects "not found", but it fails because the server answers "forbidden".

The tool calls the Claude Compliance API's Delete Code Artifact endpoint, `DELETE /v1/compliance/apps/code/artifacts/{artifact_id}`. Ordinarily, that endpoint returns 404 for a Code Artifact that doesn't exist, belongs to another parent organization, or was already deleted. When the server cannot delete in every organization that the API key reaches, however, it returns 403 with the error code `deletion_not_allowed` in place of that 404.

To tell whether this is her case, Amara can look at the error code on the 403. If it reads `deletion_not_allowed`, the response reflects the organizations her key reaches, and her tool should handle it as its own outcome alongside 200 and 404.